Thousands of overlapping scraps about water chemistry fill the notes of an aquarium-maintenance agent. The developer's cleanup ticket reads: "Merge the scraps, confirm the note count dropped, done." The second step will never pass.

In Claude Managed Agents, the notes form a memory store (beta), and the tool for merging them is a dreaming session. A dreaming session consolidates fragmented content into a separate new output store. It does not modify the original, so the original stays the same size and just as close to its 10,000-memory limit.

The ticket needs different steps after the merge. First, switch sessions over to the output store. Then archive or delete the original. Archiving, with `client.beta.memory_stores.archive(store.id)` in Python, makes it read-only and is one-way. Deleting it is permanent and removes all of its memories and versions.